**Briefing: why Thomson Reuters chose Claude in Amazon Bedrock**

*Decision.* Thomson Reuters selected Claude after extensive evaluation against both automated benchmarks and human expert benchmarks, and deployed it in Amazon Bedrock on AWS. Anthropic's customer case study attributes the choice to three factors, each explained by Thomson Reuters CTO Joel Hron.

*Factor 1: safety.* Anthropic's focus on safety matched the company's values. Hron said, "What drew me to Anthropic early on was their stance on safety and ethics—that really aligned with our core ideologies."

*Factor 2: quality.* The case study reports that Claude consistently met Thomson Reuters' rigorous standards. Hron explained why those standards are strict: "The risk of providing wrong advice is substantial, so our quality thresholds are extraordinarily high." He called the partnership with Anthropic exceptional and credited Anthropic's guidance and support with helping his engineering teams maximize the models.

*Factor 3: enterprise advantages of Bedrock.* This factor had several parts.

- Speed with security: Bedrock enables Thomson Reuters to test and deploy new Claude models rapidly while keeping strict security standards. Hron said it "lets us test new models the day they're released" and called it essential to the development process.
- Continuity: engineering teams can leverage data easily and use existing AWS playbooks, according to Hron.
- Governance: from a security and governance standpoint, Hron said the arrangement allows Thomson Reuters to be more transparent with customers about how it is controlling AI.
- Relationship: Hron described Thomson Reuters as "a very close partner of AWS" and said leveraging that partnership had been a helpful synergy.